**We run Claude Desktop through Amazon Bedrock. Can I make sure people don't give Claude standing permission to change things in our other apps?**

You can, since the week of December 7–11, 2026. Running through a provider you choose, such as Amazon Bedrock, is what Anthropic calls Claude Desktop on third-party (3P). Connectors let Claude work in other apps, and the "Always allow" choice lets it act there without asking. Admins of 3P organizations can stop people from choosing "Always allow" for actions that could change something. The control applies in chats and in Cowork.